A game studio supports an older title on a branch called `lts`, where the coding conventions differ from those on the default branch. Build engineer Rafael wants patches to `lts` reviewed by that branch's own rules.

Code Review does this when a ruleset protects the branch. If a pull request targets a non-default branch that a ruleset protects, Code Review reads `REVIEW.md`, its review-only instruction file, from that base branch. The review gets the root file, the files it includes, and most subdirectory `REVIEW.md` files.

Rafael merges an `lts`-specific `REVIEW.md` into the branch and adds a ruleset, since a classic protection rule doesn't count outside the default branch. The ruleset needs **Restrict updates**, or **Require a pull request before merging** with at least one approval plus either dismissing approvals on a new push or requiring approval of the last push.